**Windows broker redirect URI**

```
ms-appx-web://Microsoft.AAD.BrokerPlugin/APPLICATION_CLIENT_ID
```

This is the redirect URI that Claude Desktop on 3P needs on Windows to sign in through the OS identity broker, Web Account Manager. Add it to the Microsoft Entra ID app registration that the feature signs in against, under **Authentication**, on the **Mobile and desktop applications** platform. `APPLICATION_CLIENT_ID` is a placeholder: replace it with that registration's own Application (client) ID.